**Second opinions at key moments in Claude Code**

Just before settling on a plan, after the same error has come back repeatedly, or shortly before calling the work finished, a Claude Code main model such as Opus 4.6 or later or Sonnet 4.6 or later may ask another, usually more capable, model for guidance. No rule schedules these moments; the model's own judgment sets the timing. The feature behind this behavior is the advisor tool, which is deprecated and turns off in January 2027 unless `CLAUDE_CODE_ENABLE_DEPRECATED_ADVISOR` is set to `1`.